Three new graduate students join an astronomy group in two weeks, and the professor wants AI access ready for them on their first day. She needs to know what the application asks for and how long the wait is.

Applying for Anthropic's Claude Team plan for scientists, the discounted plan for verified research groups, takes two things: she confirms her institutional affiliation and briefly describes her research. Anthropic says most applications are reviewed within 5-7 business days. That figure covers most applications, so hers could take longer, and applying now leaves the most room before the students arrive.

Notice of approval comes by email. Once it arrives she can add seats right away, one for each student. Final pricing is confirmed after verification at sign up.